**An approved connector with no resolution event**

A member's connector request was granted in claude.ai, yet the Compliance API's Activity Feed holds no `admin_connector_request_resolved` for it. That's the normal outcome when a Claude Enterprise owner approves, since the owner does so by adding the connector and usually only the addition is logged. The activity to look for is `mcp_server_created`. It also appears when an Enterprise Admin API key's approval adds a connector, so its presence alone doesn't imply that an owner acted.